Reading through the output of her company's Claude Code self-hosted runner after an upgrade, an infrastructure administrator named Amara spots an unfamiliar warning that counts certificates. She wonders whether something on the machine broke.

The line comes from a deliberate change. The self-hosted runner builds a certificate file for Anthropic-managed git. Claude Code 2.1.307, released October 21, 2026, changed that file so that its trusted certificates are filtered the same way the Claude Code CLI filters them. A line marked `[runner:warn]` gives the number of certificates that were left out. Amara can search the runner's output for that marker to see how many certificates the filter excluded from the file used for Anthropic-managed git.